**Doesn't Anthropic's cookbook RAG prompt flatly forbid Claude from using anything outside the retrieved documents?**

No, it leaves a narrow exception. The answer-generation prompt in the Claude Cookbook's "Retrieval augmented generation" (RAG) guide, published in July 2024, asks Claude to stay grounded in the retrieved context but allows a departure when Claude is 100% sure that it already knows the answer. The last line of the prompt deals with format: Claude is told to answer right away and skip preamble such as 'Here is the answer'. These two lines close the prompt, after the query and the documents:

```
Please remain faithful to the underlying context, and only deviate from it if you are 100% sure that you know the answer already.
Answer the question now, and avoid providing preamble such as 'Here is the answer', etc
```